**False alarm: how do I close it out?**

*First time handling a Safety Case. The flagged messages turned out to be ordinary work. Do I have to pick some category like `other` just to submit?*

No category is needed. To tell Anthropic through the beta Safety Cases API that the case as a whole involved no violation, set `determination` to `no_violation`. Then skip `policy_categories`, or pass an empty list. In the Python SDK:

```python
import os
import anthropic

client = anthropic.Anthropic(api_key=os.environ["ANTHROPIC_ADMIN_KEY"])

case = client.beta.compliance.review.cases.respond(
    "rvc_01Hq3Zt8KpWv5NcR2yLbXs7D",
    determination="no_violation",
)
```

The value `other` belongs with a confirmed `violation` that fits no category. Be sure of the finding before you run this, since the call closes the Safety Case and the response can't be changed later.